**Creating and managing subagents in Claude Code**

Subagents handle side tasks that Claude delegates in Claude Code. To create or manage them, either ask Claude to do it or make your edits directly in `.claude/agents/` or `~/.claude/agents/`. The command that reminds you of these two routes is `/agents`, which prints the reminder. If you remember an interactive interface for subagent configurations, that is what `/agents` opens on Claude Code v2.1.197 and earlier.